**`billing_policy` and its beta header**

`billing_policy` is the part of a Claude API request that decides whether the Linked billing beta header is required. A request that sends `billing_policy` must also carry the beta header `user-profiles-billing-2026-10-01`. Requests without `billing_policy` don't need it. Linked billing is the feature that bills Claude API requests to the Claude organization of a customer who approved the developer's OAuth app, and its availability on the Claude API is beta.